**Our office is getting a new public IP next month. Can our network automation add it to the Claude allowlist, or does somebody have to click through settings?**

Your automation can do it. The Admin API has IP allowlist endpoints, currently in beta, that let your own systems read your organization's list of permitted address ranges and replace it. Your case is the typical one: with the allowlist on, requests from the new office address are blocked until that address is added, and a script can make the addition. The same endpoints handle any other edit, such as dropping ranges you have stopped using. A read-only job can also pull the list to audit it. Reads use `GET /v1/organizations/ip_allowlist`, and replacements use `POST` on the same path.